**What `thinking-binding-controls-2026-08-01` reports and configures**

`thinking-binding-controls-2026-08-01` is a Claude API beta header for conversations that replay thinking blocks. As described on September 1, 2026, it offered one reporting feature and one setting. The report is `input_transformations`, a response field that lists dropped blocks. The setting is `prefix_mismatch_behavior`, which chooses whether blocks are rejected or dropped when they fail Claude Fable 5.1's check that `system`, `tools`, and earlier messages are unchanged.